**URL mode elicitation is asynchronous (MCP SEP-1036)**

URL mode elicitation, which directs a user to an external URL for a sensitive interaction, is an asynchronous or "disconnected" flow by design. The MCP server does not block while waiting for it to complete. Model Context Protocol proposal SEP-1036 (created 2025-07-22, Final, kept as a historical record) explains that the interactions it enables are inherently asynchronous: payment flows and external authorization can take minutes or more, and some never complete because the end-user abandons them.